One status line is all that a bus-route planning tool needs: whether Claude's long planning chat was condensed on this turn, and how many tokens were cleared. The developer searched a single property of the reply and found only half of the answer.

A beta response in the C# SDK reports context management in two places. Compaction shows up as a `BetaCompactionBlock` among the blocks of `resp.Content`. Metadata about context edits is in `resp.ContextManagement`, which is nullable and lists `AppliedEdits`, each carrying `ClearedInputTokens`.

```csharp
foreach (BetaContentBlock block in resp.Content)
{
    if (block.TryPickCompaction(out BetaCompactionBlock? compaction))
        Console.WriteLine($"compacted: {compaction.Content is not null}");
}

if (resp.ContextManagement is { } ctx)
{
    foreach (var edit in ctx.AppliedEdits)
        Console.WriteLine($"cleared {edit.ClearedInputTokens} tokens");
}
```

The compaction block's `Content` can hold secrets, so it should never be shown or logged. The loop prints only whether it is present.